A veterinary clinic chain's developer wraps all her calls in one function that retries forever on any server error. The calls manage Claude in Slack through the Claude Tag API, which is in beta and limited to Claude Enterprise organizations.

The wrapper needs a retry limit and some exceptions. A `503` is usually temporary, and a `500`, an internal error, is handled the same way: resend the unchanged request with exponential backoff and a limited number of retries.

Plain resending doesn't apply when the request creates a Claude Tag Bundle or is for a Bundle's repositories or plugins. For repositories or plugins, she should read the list again to see what was stored, then retry with exponential backoff if the change is still needed. Requests that create a Bundle should also stay out of the automatic resend. If every retry fails, the wrapper should stop so the cause can be investigated.